After two meal-kit companies merged, one engineering group was on AWS and the other on Google Cloud. They want a shared menu-costing agent that runs for long stretches, and neither group wants to change providers to get it.

Claude Managed Agents, Anthropic's pre-built agent harness, is offered on four platforms:

- the Claude API
- Amazon Bedrock
- Claude Platform on AWS
- Claude Models on Google Cloud (Anthropic managed)

The AWS group has two of these to choose from and the Google Cloud group has one. Status does not help them pick: Managed Agents is in beta on every model on all four platforms.

Behavior might. On the three cloud platforms, some features and session behavior differ from the Claude API, so each group checks its platform's differences before assuming one design works identically for both.